People who want to help Anthropic improve dictation (speech-to-text prompts) and voice mode (spoken conversations) in the Claude mobile apps can contribute their own audio. On the Free, Pro, Max, and Ultra plans, this is done by choosing to share dictation recordings. It is opt-in: unless a user makes that choice, Anthropic removes the recording once the speech has become text.